**Live artifacts, designs, and slide decks from other sessions**

Live artifacts, designs, and slide decks that other sessions made on the device are available to Claude in Claude Desktop on third-party (3P). In a task, Claude can find, open, and change them. From Claude Desktop 20.3155.0, a chat has the same reach. There, Claude makes most of these changes without asking, and it asks first in cases such as a live artifact that can use connectors. In earlier versions, a chat is limited to the artifacts that it made itself.